**I run a platform team and people keep asking me which model and effort setting to pick. How does Block's AI lead want that guidance delivered?**

He wants it very clear and, where possible, automatic. Bradley Axen, Block's Head of AI Capabilities, told Anthropic in October 2026 that as someone working centrally on how Block does AI, he wants recommendations along the lines of "Use this model on high as the default for this kind of task." That example pairs a model with an effort level, here high, for a given type of work. Axen added that the tools have to apply such choices automatically as much as possible, while experts are left to explore when they want to.